**Where do tool outputs end up in the Claude Ruby SDK's runner? I need to trim them and can't find a callback.**

No hook in the Ruby tool runner (beta) returns them. The runner executes the turn's tools and adds their results to its own message list automatically, so you edit that list directly. Once `next_message` has returned, the results are the final entry:

```ruby
message = runner.next_message
tool_results_message = runner.params[:messages].last
```

That entry is a user-role message holding the `tool_result` blocks, which you can change in place, whether to transform the output or to add `cache_control`. Do it straight away. The next request sends those results to Claude, so the edit has to be finished before that request goes out.